The month-end-prep skill is part of Anthropic's small-business plugin, kept in the GitHub repository anthropics/knowledge-work-plugins. It reconciles a business's accounting ledger, which can be MYOB, NetSuite, QuickBooks, Xero or Zoho Books, against settlements from PayPal, Shopify, Square and Stripe. Along the way it flags transactions that need attention, suspicious duplicates and missing receipts. It then writes a plain-English narrative of the profit and loss (P&L) and exports a close packet made of an xlsx file and a one-page PDF.